In explaining its purpose, the `ai-tool-handoff` skill of Anthropic's corporate-legal plugin (in the `claude-for-legal` repository) characterizes the bulk-review tools Luminance and Kira. It says they are "good at one thing: reading 500 contracts and finding every change-of-control clause." The skill considers them less good at judgment, and its example is deciding whether a particular change-of-control provision is actually triggered by the deal's structure. The skill therefore hands the bulk extraction to the tool and runs a quality check on what comes back.